Sometimes a Helm install of a Claude Enterprise MCP tunnel fails with a hook error before the setup Job's pod has even started. Other times a rollout stalls on a pod status that none of the specific fixes cover. Both situations are resolved by correcting what `kubectl -n mcp-tunnel describe pod <pod>` names, with your own install name if it differs. In the rollout case, apply the change afterward.